Following an agent's progress, changing its direction and replying when it stops to wait are all handled by one mechanism in Claude Managed Agents (beta): event-based communication. To watch a session, you open its event stream. To steer it, you send it events. When it pauses because it needs input, your answer lets it move on. These three activities together describe how an application talks to a Managed Agents session.